**`ant auth login --profile admin --admin` fails with `This organization doesn't allow signing in without an API key`. Now what?**

Swap the flag. When the admin sign-in for the Claude Admin API gives that error, run the commands again with `--scope "org:admin"` where `--admin` was:

```bash
unset ANTHROPIC_API_KEY

ant auth login --profile admin --scope "org:admin"
export ANTHROPIC_AUTH_TOKEN=$(ant auth print-credentials \
  --profile admin --access-token)
```

The access token you get this way has a limit to plan around. It can manage your organization, but it can't call Claude. Use it for administrative work such as handling members, invites, and workspaces, and don't expect model requests to work with it.